**Q: My guess is that documents the claude-for-legal investigation skill finds irrelevant just get dropped with no record. Correct?**

That's mistaken. The internal-investigation skill in Anthropic's employment-legal plugin gives every reviewed document one of two dispositions, and both leave a record. A document marked `surfaced` meets one or more of the pull criteria (the skill's tests for potential significance) and is added to the investigation log as an entry. A document marked `reviewed-nothing-significant` was reviewed and met none of them; it is recorded in `documents-reviewed.yaml` with a one-line description only. The irrelevant documents therefore get no full log entry, but the attorney can still see that each was reviewed.